A charity's operations lead, Tobias, has a report on his desk that he half trusts. He doesn't want a long essay full of hedges. He wants someone to examine it and tell him clearly what they conclude.

The Claude marketplace plugin "What If the Detective Built This," by Lex, is described as giving exactly that kind of answer. Its listing says it will "give a plain-verdict review when asked to have the Detective take a look." The review is tied to a request: the user asks for "the Detective" to look at the matter. So once Tobias has added the plugin to Claude, he shares the report and writes something like, "Have the Detective take a look at this." According to the listing, the result is a review that ends in a plain verdict.